# Pull request description: repair the hourly triage deployment

**Problem.** Our ticket-triage agent runs as a scheduled deployment in Claude Managed Agents (beta), starting a session every hour. A labeling subagent that the agent references was archived. The next trigger recorded a failed deployment run with `error.type: "agent_archived_error"` and paused the deployment.

**Already done.** The agent was updated to replace the archived subagent.

**Why that wasn't enough.** A deployment stays on the single agent version it runs, whatever later happens to the agent. Ours still points at the version that references the archived subagent.

**Change.** A Python script finishes the repair:

```python
client.beta.deployments.update(deployment.id, agent="agent_01ghi789")
run = client.beta.deployments.run(deployment.id)
# inspect the run, then:
client.beta.deployments.unpause(deployment.id)
```

1. The update sends the unchanged agent ID in `agent`, which moves the deployment to the agent's latest version. The C# and Go SDKs call the field `Agent`.
2. The manual run tests the result before the schedule is back on. It creates a session immediately, outside the schedule, and its deployment run shows `trigger_context.type: "manual"`.
3. The unpause restores the schedule.

**Reviewer note on the gap.** The hours that passed during the pause won't be replayed. Missed triggers aren't backfilled, and unpausing picks up at the next scheduled occurrence.

**Risk to watch.** This deployment has async tools enabled. Should a run's session be unable to use them, that run fails with `session_creation_rejected_error` and the deployment does not pause, so check the run list after merging. If runs fail that way repeatedly, update the deployment with `async_tools` set to `{"type": "disabled"}`.